A developer who wants Claude to check changes on their own machine before pushing can start a local review on demand. Code Review for Claude Code works on GitHub pull requests, so this earlier, local check comes from another tool: the code-review plugin, which can be found by browsing the Claude Code plugin marketplace.